**Accessibility for MCP Apps**

The accessibility guideline for MCP Apps, the interactive interfaces that appear within Claude's conversational flow, states that an app must be usable by everyone. Contrast should stay high, at WCAG AA minimum. The app should support keyboard navigation and provide text alternatives for visual content. Developers should also test the app with assistive technologies.